# Before and after: moving agent creation out of a PHP controller (Claude Managed Agents)

In Claude Managed Agents, an agent is a persistent, versioned definition, and a session is a run that refers to it. The code here needs PHP SDK 1.0.0 or later and uses the `$client->beta` calls.

**Before.** A web controller called `$client->beta->agents->create()` on every request and then opened a session. Agent creation belongs in setup, not in the request path.

**After, part one: setup.** Name, model, system prompt and tools are supplied a single time, and the result is reusable:

```php
$agent = $client->beta->agents->create(
    name: 'Ticket Fixer',
    model: 'claude-opus-5-6',
    system: 'You are a helpful coding assistant.',
    tools: [
        BetaManagedAgentsAgentToolset20260401Params::with(
            defaultConfig: BetaManagedAgentsAgentToolsetDefaultConfigParams::with(
                permissionPolicy: BetaManagedAgentsAutoPolicy::with(),
            ),
            configs: [
                BetaManagedAgentsWebFetchToolConfigParams::with(enabled: false),
                BetaManagedAgentsWebSearchToolConfigParams::with(enabled: false),
            ],
        ),
    ],
);
// store $agent->id and $agent->version
```

That toolset entry is complete for `auto` permissions with the web tools off. Because `auto` lets a call pause for approval, the application's event loop has to respond: `deny` for unattended runs, and never `allow` across the board.

**After, part two: the request.** The controller repeats none of the definition. It names the stored agent and an environment:

```php
$session = $client->beta->sessions->create(
    agent: ['type' => 'agent', 'id' => $agentId, 'version' => $agentVersion],
    environmentID: $environment->id,
    asyncTools: ['type' => 'enabled'],
    title: 'Fix ticket',
);
```

The `agent:` array holds the literal `'type' => 'agent'` together with the `id` and `version` saved during setup. The remaining three arguments are `environmentID:`, `asyncTools:` and `title:`. The call returns a session object, and `$session->id` identifies it in later calls.